**Finding out whether a spare process accepted its session**

After `claim()` on a spare from `prewarm()` (alpha, TypeScript Agent SDK v0.3.282 or later), the `Query` arrives synchronously, so acceptance is reported separately. Success delivers the session's working directory and ID, plus `sdkMcpSettled` and an optional `parkedMs`. Failure has three causes: a refusal by Claude Code, a process that had already exited or been closed, or a session running without the requested `model` or `maxThinkingTokens`. The `SpareProcess` member that reports this is the `claimed` promise:

```typescript
const { cwd, sessionId } = await spare.claimed;
```